Looking for a top-level `id` or a `processed_at` field on a Claude Managed Agents preview event turns up nothing, since `event_start` and `event_delta` (the beta event deltas feature) lack both. Correlation works by reference instead. The start event announces an upcoming message in `event.id`, every delta points back to it through `event_id`, and the buffered `agent.message` finally arrives with that same value as its `id`. The key throughout is the ID of the event being previewed.